**Q: I assume NDA triage and vendor contract review are separate commands in the commercial-legal plugin?**

They share one command. In the commercial-legal plugin of Anthropic's claude-for-legal repository, both jobs run through:

```
/commercial-legal:review
```

For a vendor MSA (master services agreement), such as a draft SaaS agreement sent over by procurement, the command reviews the document against your team's playbook of contract positions, flags deviations, proposes redlines and routes the matter to the right approver. For an inbound NDA, such as one that sales needs to sign, it does a fast triage to GREEN / YELLOW / RED so that lawyer time goes only to the NDAs that need it. The plugin's README describes every output as a draft for attorney review.